**One retry per user message runs out early in multi-agent apps**

Consider a research app on the Claude API in which one user message starts an agent and three subagents. If the app allows one retry per message and the first subagent's request is refused, nothing is left when a second subagent or the main agent is refused as well. Several `stop_reason: "refusal"` responses can come out of that one turn. The fix is to budget retries for each request.